"No stated reference on file" is the wording required for a portfolio figure that has nothing to be measured against; calling it "typical" or "high" is ruled out. Figures that do have a reference are described as within or outside it, with no good-or-bad judgment. In three or four sentences, the advisor learns where the household stands and which one or two differences matter most. These rules define the Executive Summary of the portfolio-rebalance-review skill, one of the workflows in Anthropic's Claude for Financial Advisors plugin.